**While going through the roles our Enterprise Frontier Safeguards stack created, I noticed one has `kms:DescribeKey`. Which is it, and what does it do in the bucket?**

That is the IAM role ending in `verify`, one of seven that Anthropic uses for customer-owned storage on Amazon S3 in the Enterprise Frontier Safeguards beta. It holds three permissions on the bucket's KMS key: `kms:GenerateDataKey`, `kms:Decrypt`, and `kms:DescribeKey`.

In the bucket, the role works with test objects under `verify/`. It writes, reads, and deletes them and their versions, and it lists object versions under that prefix. It also reads the bucket's configuration. For `inventory/`, it can list the prefix and read the inventory report manifests kept there.